A tunnel kept outside the organization's default workspace needs two extra steps in a programmatic-access Helm deployment of Claude Platform MCP tunnels, which are in research preview. First, add the Workload Identity Federation rule's service account to that workspace, since workspace membership is what the Tunnels API checks for authorization. Second, with the account now a member, put the workspace's ID (it has the form `wrkspc_...`) into the chart's `values.yaml` as `api.wif.workspaceId`.